**What `stream_events(session.id)` returns and when to call it (Ruby)**

`client.beta.sessions.events.stream_events` belongs to the Claude Managed Agents beta in the Anthropic Ruby SDK. It connects to a session's live feed over server-sent events (SSE) and hands back a stream that `stream.each` walks through. The feed has no memory of anything earlier than its opening, so this call goes ahead of the `user.message`.

```ruby
stream = client.beta.sessions.events.stream_events(session.id)

client.beta.sessions.events.send_(
  session.id,
  events: [{type: "user.message", content: [{type: "text", text: "Review the auth module"}]}]
)

stream.each { |event| puts event.type }
```